**With the tool runner in the Anthropic Java SDK, if I turn on streaming, do I get one long stream for the whole conversation? And who executes the tools then, me or the SDK?**

You get one stream per turn, and the runner still executes the tools. Calling `toolRunner.streaming()` yields a separate `StreamResponse` for each turn of the exchange with Claude, so an exchange that spans three turns gives you three `StreamResponse` objects. You don't take over tool execution by streaming.

One responsibility does stay with you. The streaming runner executes a tool call even when its input is invalid JSON, so each tool has to validate its own input before it acts on it. A call that `max_tokens` cut off is handled differently: the runner skips it.